Ravi, a backend developer at a bike rental company, has a function in his own application that he wants the Linear agent to use. He wants it executed by his own host process rather than inside the agent's session.

The Linear × Claude Managed Agents bridge in anthropics/claude-quickstarts names this the Custom tools extension, described as host-side execution. It works through a pair of events: `agent.custom_tool_use` for the agent's use of the tool, and `user.custom_tool_result` for the result. The project's `CLAUDE.md` lists it among six extensions to offer once the base bridge works. It directs Claude to take the exact shapes from the `/claude-api` skill's `shared/managed-agents-*.md` docs, with edits made in `agents/linear-assistant.md` and/or `src/agent.ts`.